To make the consent page look cleaner, a front-end contractor for a bookkeeping app proposes showing only the requesting tool's name and an Approve button, with the return address removed as clutter.

The return address has to stay. The bookkeeping app's sign-in service is an authorization server under the Model Context Protocol (MCP) authorization specification (2026-07-28), and it accepts Client ID Metadata Documents, the metadata about clients that an authorization server fetches. Such a server MUST clearly display the redirect URI hostname during authorization. The redirect URI is where the user's browser is sent once authorization finishes. The requirement exists because the metadata documents alone cannot prevent `localhost` URL impersonation. The contractor therefore keeps the hostname plainly visible on the page, and for `localhost`-only redirect URIs, the server SHOULD display additional warnings as well.